**Are agent sessions tracked outside the regular org totals?**

*Since Claude Managed Agents is a beta, I assumed its consumption lives in some separate report and I'd have to add it to our Console numbers by hand. True?*

That assumption would make you count it twice. Usage from Managed Agents sessions already counts toward your organization's totals in the Claude Console. Two pages include it:

- The **Usage** page, at `platform.claude.com/spending/api-usage`
- The **Cost** page, at `platform.claude.com/spending/cost`

The organization figures on both pages therefore contain your session activity without any manual addition. To see token usage for each agent, set **Group by** to **Agent** on the Usage page.